A touring orchestra's developer needs to push one changed Claude setting to the Slack channel for every tour stop. Some channels were configured by stage managers months ago, others never, and she worries that a setup call would wipe the managers' choices or fail on existing channels.

Neither happens with Set Up Slack Channel in the Claude Tag API (beta, Claude Enterprise organizations only). The request needs Slack's own workspace and channel IDs. When the channel is already set up, meaning that Claude Tag holds a settings record for it, the request applies the settings that were sent, leaves the others unchanged, and returns the channel.

She can therefore send the same request, containing only the one setting, to every tour channel. The status is `200` for an existing channel and `200` for a new setup, so the status code won't tell her which channels were new.